Tools and request settings travel as separate arguments when a Go program sets up automatic tool execution on the Claude API. The tools form a `[]anthropic.BetaTool` slice. The model (for example `anthropic.ModelClaudeOpus5_6`), `MaxTokens` and the messages go into a `BetaMessageNewParams` nested inside `anthropic.BetaToolRunnerParams`. Both are handed to `client.Beta.Messages.NewToolRunner`, the constructor of the SDK's beta tool runner. One further call carries the exchange through all of its tool calls:

```go
finalMessage, err := runner.RunToCompletion(ctx)
if err != nil {
	log.Fatal(err)
}
fmt.Println(finalMessage)
```

That method, `RunToCompletion`, takes a context such as `context.Background()`.